**Reusing a tutoring session's history on every follow-up to Claude**

A tutoring app resends the whole lesson with each student question and wants Claude to skip work it has already done. In the Claude Messages API, prompt caching handles the lookup by itself: for a follow-up message, it picks the longest run of previously cached blocks. The app's job is to mark, on every turn, the last block of the last message with `"cache_control": {"type": "ephemeral"}`, which caches the conversation incrementally. When that message has several blocks, the marker belongs on the final one:

```json
{
  "role": "user",
  "content": [
    {"type": "text", "text": "That makes sense."},
    {"type": "text", "text": "Give me a harder fractions problem.", "cache_control": {"type": "ephemeral"}}
  ]
}
```